**How to manage an orchestrator agent's context**

In a hierarchical multi-agent system, one central agent, called the orchestrator or supervisor, delegates work to specialist agents. Anthropic's guide "Building Effective AI Agents" names context management as the key challenge of this design, because the orchestrator's context may grow too complex for one agent to manage effectively. The result is a performance bottleneck as agents struggle to stay coherent across extended interactions.

*Recognize the symptoms.* The problem shows up in three ways: context window overflow, degraded reasoning performance, and coordination failures between agents.

*Clear what is stale.* Context editing automatically removes stale tool calls and results when an agent approaches its token limits. It does this while keeping the flow of the conversation intact.

*Store information outside the window.* Memory tools let agents save and retrieve information outside the context window. They work through file-based systems that persist across sessions.

*Limit what tools return.* The guide suggests that you also consider building four features into your agents' tools, with sensible defaults:

- pagination
- range selection
- filtering
- truncation

Responses should be capped at manageable sizes, with "something like 25,000 tokens" offered as an illustration. The purpose of the cap is to prevent context exhaustion.

The three measures act at different points. Tool design limits how much enters the context, context editing clears tool calls and results that have gone stale, and memory tools hold information elsewhere until an agent retrieves it. The guide says that successful hierarchical implementations need solid context management strategies of this kind.